`periods.json` and `figures-short-page.csv` are two outputs of `pulse_compute.py`, the compute engine in the morning-plant-pulse skill of Anthropic's Claude for Manufacturing plugin. They are written for the short Operations page, described in `short-page.md`, and their reader is the script `render_short.py`, not Claude. The full Operations page needs neither file, and the skill tells Claude not to read them into its reply.